**Extra cache cost after falling back**

*From someone watching the bill:* We use prompt caching with a long prompt. When a Claude model refuses and our code resends to another model, we seem to pay to write that prompt all over again. Is that expected, and can we avoid it?

*Answer:* It's expected. On a retry to a second model the prompt cache starts cold, so the retry writes the prompt into the second model's cache instead of reading what the first model had cached. The way around that cost is fallback credit: on models that return a token, redeem the credit to avoid paying for that write. The condition matters, since this applies only to models that return a token. With other models, plan on the cache write as part of retrying after `stop_reason: "refusal"`.